`tunnel-setup` is the Secret that holds the setup token on a Helm install while you replace a certificate authority (CA) that setup created for a Claude Enterprise MCP tunnel. Keep the token until the tunnel passes its tool-call test. After that, delete any `tunnel-setup` Secret. On both Helm and Docker Compose, have an Owner revoke each setup token obtained for the replacement under **Setup tokens**, skipping any that is already revoked.